A job-shop owner is preparing a quote and learns that the planned operation steps for the part never made it into the joined workbook. She wonders whether the estimate will assume the part needs no machining time.

It will not, under the consolidated dataset contract of the claude-for-manufacturing plugin in anthropics/claude-plugins-official. The `quote-build` skill finds hours through an hours ladder, an ordered series of bases called rungs. If the `routings` tab is absent, `quote-build` starts that ladder at closed-job actuals or below. It names the tab as missing and never treats the gap as no operations.

A related rule covers `operation_actuals`, the tab that records actual setup and run hours per work order operation. If that tab is absent, the ladder has no rung 2, and the tab is named as missing. Either way the owner is told what was unavailable.